# The Agentic Loop in Claude Code

Claude Code is easiest to understand through its agentic loop, a cycle in which it keeps working on a request until the outcome can be checked against the goal. The loop starts when a person types a prompt. Claude Code then moves through three stages:

1. **Gather context.** Claude collects the information that the task requires.
2. **Take action.** Claude does something concrete, such as editing a file or running a command.
3. **Verify results.** Claude examines what happened and decides whether it achieves what the prompt set out to do.

The third stage controls what comes next. When the check succeeds, Claude finishes and waits for the person's next prompt. When the results fall short, Claude returns to the loop and makes another attempt, repeating until the work is both complete and verifiable. A single prompt can therefore produce several rounds of gathering, acting and checking.

The person who wrote the prompt is not shut out while this happens. At any stage they can supply more context, interrupt, or steer the model toward the goal they have in mind.

This loop is one of four agentic concepts that Claude Code brings together inside the terminal. The other three are a managed context window, tools, and configurable permissions. In combination they allow Claude Code to read a codebase, act on it and check its own work, and that ability is the fundamental difference between Claude Code and a chat window.